`code_execution_20260120` extends the Claude API code execution tool with two features: REPL state persistence, and programmatic tool calling, in which code inside the sandbox calls the request's other tools. The version before it, `code_execution_20250825`, supports Bash commands and file operations and behaves the same way on every supported model. On Claude Haiku 4.5 the two added features aren't available. A Python SDK request selects the version like this:

```python
tools=[{"type": "code_execution_20260120", "name": "code_execution"}]
```